**Briefing for the network team: on-prem access to Claude Gateway on Cloud Run**

*Situation.* Claude Gateway, when deployed with the Terraform module in `examples/gateway/gcp/terraform` of the anthropics/claude-code repository, runs on Cloud Run with internal-only ingress by default. Opening it to the internet is not a way around this. The module has no public-ingress setting, since `/login` in Claude Code refuses gateway hosts whose names resolve to public addresses.

*What already works.* The gateway's `public_url`, set in `gateway.yaml`, stays on the `run.app` URL. Google manages the certificate for that URL, so this design calls for no load balancer and no certificate supplied by the company.

*What is missing.* Corporate on-prem clients cannot reach `run.app` through internal ingress alone. Three pieces of networking close the gap:

1. A Private Service Connect endpoint for Google APIs, which is an internal VIP (virtual IP address) in the VPC.
2. A Cloud DNS private zone for `run.app` that resolves `*.run.app` to the IP of that endpoint.
3. Routing from the on-prem network to the endpoint, over Cloud VPN or Interconnect.

*Who owns it.* These pieces belong to the operator or the network team. Cloud Run does not create them. The Terraform module leaves them out as well, because this kind of networking is normally managed centrally in the network or hub project.

*Action requested.* The module's README advises validating that the endpoint, the DNS zone and the routing are in place before anyone relies on internal ingress. It points to Google's page [Private networking and Cloud Run](https://cloud.google.com/run/docs/securing/private-networking).